**I've been doing migrations for years and I trust the code over what people remember. If my preflight answers and the code analysis point different ways, modernize-brief goes with the code, correct?**

No, it goes with your answers. The code-modernization plugin's modernize-brief command treats `PREFLIGHT.md`, when it exists, as constraining the plan more than anything derivable from the code, and it never overrides a human's answer with a guess.

That file holds two things nothing else has. One is the human's answers to preflight Check 0: scope, local build and test, bespoke build infrastructure, prior attempts, and what is off limits. The other is the Check 6 scope boundary, which records whether the code is a slice of a larger codebase and what outside it depends on code inside it.